**Will self-rationing work on the library's model?**

The developer for a public library network read that Claude can be told how many tokens a job may use and adjust its pace. She wants this for the Claude API agent that compiles themed reading lists, and has scheduled an afternoon to add it.

The feature she has in mind is the task budget, an advisory token allowance visible to the model. Three conditions affect her plan. Task budgets are in beta. They come with a streaming requirement, so code that waits for one complete response may need changing. They are also not available on every current model, which makes model support the first thing to confirm, before any wiring begins. If the reading-list agent's model is supported, she sets the budget once on the first request of each task and then verifies that the agent's actual token use follows it.